**Hand-written API calls compared with the Bitsight MCP server**

An organization that uses Bitsight can reach its data by building an integration or by writing API calls by hand. The Bitsight MCP server, offered as a plugin in the Claude marketplace, replaces that work with a plain-language request. It connects Claude to the organization's Bitsight data and the full Bitsight API.

*Choosing an operation.* With hand-written calls, the person writing them selects each operation. With the server, Bitsight's listing says, Claude finds the right one across 1,000+ endpoints spanning security ratings, findings, alerts, vendor portfolios, third-party risk and threat intelligence.

*Exploring the API.* Discovery is built into the server. Through it, the API groups can be listed, operations can be listed or searched, and full OpenAPI schemas can be read, all from a conversation with Claude.

*Getting product guidance.* The server can search the Bitsight Knowledge Base, so a user with a question about the product finds guidance without leaving the conversation.

*The interface.* In place of custom integration code, the server exposes nine tools. Two begin with "invoke": `invoke_query_api` and `invoke_mutate_api`. Two begin with "list": `list_api_groups` and `list_apis`. Two begin with "search": `search_apis` and `search_kb`. The remaining three are `read_api_schema`, `resolve_term` and `submit_api_advice`.